Priya maintains her team's infrastructure as Terraform code. A colleague has already set up a Claude agent on Amazon Bedrock, and she wants her configuration to read that agent's details.

The Anthropic Terraform provider has a data source for this, `anthropic_beta_bedrock_agent`. A data source is a lookup that reads something that already exists, and this one retrieves a Managed Agents `agent` on Amazon Bedrock. Its only required argument is `agent_id`, a String holding the unique identifier of the agent to retrieve.

```hcl
data "anthropic_beta_bedrock_agent" "support" {
  agent_id = var.agent_id
}
```

`terraform init` installs the provider from the Terraform Registry when the configuration uses `source = "anthropics/anthropic"`, the only official source address. The provider is public beta software, so Priya should allow for breaking changes that may require updates to her configuration.